**How can I confirm that a customer was marked as EFS eligible?**

*Someone on our team says they marked the customer in the Claude Console. I fetched the user profile and `policy_attestations` is empty. So they didn't, right?*

You can't conclude that unless you sent the right beta. Retrieve the user profile with the `platform-efs-attestation-2026-11-05` beta and read `policy_attestations`, which is `policyAttestations` in Java and PHP and `PolicyAttestations` in C# and Go. Without that beta the field might be empty, so the response can't confirm a mark for Enterprise Frontier Safeguards (EFS).

Watch the type as well. Since your teammate used the Console, the mark might show the type `unspecified`. A mark with that type still counts.